**Fetching every employee's expenses at once**

Checking an engineering team's Q3 spending takes one expense lookup per person. In the November 24, 2025 Claude Cookbook example, `claude-sonnet-4-6` handled this by writing Python that collected a `get_expenses` call for each entry in `team_members` and awaited them all together, so the lookups ran in parallel. The code ran in the code execution environment and called the developer's tool from there. The Claude API feature that allows this is programmatic tool calling (PTC), enabled through the beta messages API with `advanced-tool-use-2025-11-20`.

```python
expense_tasks = [get_expenses({'employee_id': member['id'], 'quarter': 'Q3'})
                 for member in team_members]
expenses_results = await asyncio.gather(*expense_tasks)
```